**`400` for a malformed Slack ID in the Claude Tag API**

`400` comes back from the Claude Tag API (beta, Claude Enterprise organizations only) when an ID issued by Slack fails a format check. The checks cover query parameters and the values under `slack` in a request body. Any one of these triggers the error:

* The first letter is wrong, as it is for the API's own `slch_` and `slws_` IDs.
* Something other than a capital letter or digit follows the first letter.
* The length exceeds 32 characters.